**Q: A teammate says a Zoom RTMS client can ask for a clean shutdown, and can also opt in to just one person's video. Are there really messages for those?**

Your teammate is right. The `RTMS_MESSAGE_TYPE` enum, as listed in the RTMS reference of the partner-built Zoom plugin for Claude, has a request and response pair for each.

To request a graceful stream shutdown, the client sends type 21, `STREAM_CLOSE_REQ`, and the server responds with type 22, `STREAM_CLOSE_RESP`.

For a single participant's video stream, the client sends type 28, `VIDEO_SUBSCRIPTION_REQ`, and the server responds with type 29, `VIDEO_SUBSCRIPTION_RESP`. Type 28 covers both subscribing to and unsubscribing from that one stream.